Tomás switched on change tracking in his translation agent, yet his undo step never runs: the ID he tries to save from each user message comes back missing. He is using file checkpointing in the Claude Agent SDK, where a user message's UUID is the restore point handed to a rewind. Those UUIDs arrive in the response stream only when the `replay-user-messages` extra argument is set, so enabling checkpointing alone isn't enough.

In Python:

```python
options = ClaudeAgentOptions(
    enable_file_checkpointing=True,
    extra_args={"replay-user-messages": None},
)
```

In TypeScript:

```typescript
const opts = {
  enableFileCheckpointing: true,
  extraArgs: { "replay-user-messages": null }
};
```

With the argument in place, `message.uuid` is available to store and pass to `rewind_files()` (Python) or `rewindFiles()` (TypeScript). Each prompt that starts a turn is a checkpoint, while a user message carrying a tool result is not one.